**Q: Every month I end up digging through exports to work out who hasn't paid us yet. We bill through Sequence. Could Claude take over that digging?**

Invoice tracking is one of the things the Sequence connector for Claude is built for. With the connector added, Claude can review your Sequence invoices to find outstanding and overdue revenue. Its invoice tools include `getInvoice`, `listInvoices` and `getOutstandingInvoices`. The connector is meant to let you ask billing questions in plain language instead of working through dashboards and exports, so a request such as "show me our outstanding invoices" is the kind of question this feature addresses.